"Tool, skill, or subagent? Decomposing an agent that outgrew its prompt" was a workshop at Code w/ Claude 2026 Tokyo. Karan Sampath of Anthropic was its presenter, and the agenda scheduled it for 14:00–14:45 Japan Standard Time (JST), among the afternoon sessions. The workshop addressed a design question for people building agents: when does a piece of logic belong in a tool, when in a skill, and when in a subagent?